After each study session, Amara writes herself flashcards to check whether the material stuck. She is a data analyst learning to use Claude through Vertex AI, and she would also like something that marks the end of her studies.

The Claude Academy course "Claude on Google Cloud" has those checks built in. It contains 9 quizzes. Eight of them close the topic modules, one each for accessing Claude with the API, prompt evaluation, prompt engineering techniques, tool use with Claude, Retrieval Augmented Generation, features of Claude, Model Context Protocol, and agents and workflows. The ninth is the final assessment quiz. A completion badge is listed at the very end of the course, after that assessment. Amara can finish a module's lessons, take its quiz, and then continue to the next module.